"Show companies hiring AI engineers this month" is ambiguous in Common Room: it might mean net-new companies, held as `ProspectorCompany` records, or accounts already in the workspace, held as `Organization` records. The rule for such cases is that Claude asks the user which one they want, and decides the object type ahead of running the query. A results list then never combines `ProspectorCompany` fields with `Organization` fields. These instructions come from the prospect skill in the partner-built Common Room plugin.